**How to run a server-side Zoom OAuth flow with PKCE**

These steps follow the PKCE guide in the OAuth skill of the Zoom plugin (`partner-built/zoom-plugin` in Anthropic's knowledge-work-plugins GitHub repository). PKCE, Proof Key for Code Exchange, extends OAuth 2.0 with two values: the `code_verifier`, a random secret that the app generates, and the `code_challenge`, its SHA256 hash. In the code, `generatePKCE()` is the guide's helper that returns both.

**1. Generate the pair, store the verifier and redirect.** The verifier has to be held securely until the token exchange, and on a server it goes in the session. The user is then sent to Zoom's authorization endpoint with five query parameters.

```javascript
const { code_verifier, code_challenge } = generatePKCE();
req.session.pkce_verifier = code_verifier;

const authURL = new URL('https://zoom.us/oauth/authorize');
authURL.searchParams.set('response_type', 'code');
authURL.searchParams.set('client_id', process.env.ZOOM_CLIENT_ID);
authURL.searchParams.set('redirect_uri', process.env.ZOOM_REDIRECT_URL);
authURL.searchParams.set('code_challenge', code_challenge);
authURL.searchParams.set('code_challenge_method', 'S256'); // SHA256

res.redirect(authURL.toString());
```

**2. Exchange the code in the callback.** Read `code` from the query, retrieve the stored verifier, and POST a form-encoded body to `https://zoom.us/oauth/token`. Supplying the original verifier proves that the app possesses it. The guide's server-side request also sends a Basic authorization header built from the client ID and client secret.

```javascript
const { code } = req.query;
const code_verifier = req.session.pkce_verifier;

const response = await axios.post(
  'https://zoom.us/oauth/token',
  qs.stringify({
    grant_type: 'authorization_code',
    code: code,
    redirect_uri: process.env.ZOOM_REDIRECT_URL,
    code_verifier: code_verifier
  }),
  {
    headers: {
      'Authorization': `Basic ${Buffer.from(
        `${process.env.ZOOM_CLIENT_ID}:${process.env.ZOOM_CLIENT_SECRET}`
      ).toString('base64')}`,
      'Content-Type': 'application/x-www-form-urlencoded'
    }
  }
);
```

**3. Save the tokens and clean up.** On success, take `access_token` and `refresh_token` from the response, save them, and run `delete req.session.pkce_verifier`. The guide wraps the exchange in a try/catch block that answers HTTP 500 with "Token exchange failed" when it does not succeed.